Before changing a shared Claude Tag access bundle, find out which places it reaches. That list sits on the bundle's own page under `Where it applies`, and the page opens when you click the bundle. Two other parts share the page. Text that should travel to every place the bundle covers goes in `Instructions`. The connections, repositories, domains, and plugins it gives Claude in Slack are under `What's in it`, where connections appear as connectors and the `Add` control brings in each new item.